**Claude Tag service accounts**

Claude Tag is the product through which Claude works in a Slack workspace. When it handles a request in a Slack channel, Claude acts under service accounts of its own. If Claude takes an action in a connected tool, such as an issue tracker or a data warehouse, that action is attributable to those service accounts, and the external system sees the agent's own account making the request. This identity model covers channel work. One-to-one DMs from members who have connected a Claude account run on that member's claude.ai account instead.